**Q: Should my code delete thinking blocks from finished tool cycles, or does the Claude API handle it?**

Once the tool use cycle is complete and a new `user` turn begins, that cycle's thinking block no longer has to stay in context. Who removes it depends on the model.

On Opus models before Claude Opus 4.5, Sonnet models before Claude Sonnet 4.6, and Haiku models through Claude Haiku 4.5, the API drops the block automatically when you pass it back.

The block stays by default on Claude Opus 4.5 and later Opus models, Claude Sonnet 4.6 and later Sonnet models, Claude Haiku 5.5, Claude Fable 5.2, 5.1 and 5, Claude Mythos 5.2, 5.1 and 5, and Claude Mythos Preview. To remove it there, use thinking block clearing, a context editing strategy.